`/corporate-legal:customize`, a skill in the corporate-legal plugin of Anthropic's claude-for-legal repository, lists adjustable settings for each module in the user's practice profile. Under the Board & Secretary module it shows house consent format, signatory preferences and committee structure. For the Public Company module it shows the reporting calendar, disclosure controls and 10-K/10-Q review timing. The Entity Management module's settings are the entity table, registered agent, filing jurisdictions and annual report calendar.